A freelance translator who pays for a Pro plan has used the same model for months and has heard that it is about to disappear from the menu where she chooses a model. She wants to know the date and whether her phone app is affected. In a claude.com changelog entry dated November 24, 2026 and labeled "Deprecated", Anthropic announced that Claude Sonnet 4.6 would leave the model selector on December 8, 2026. The change covered chat and Claude Cowork on Free, Pro, Max, and Ultra plans, including in Claude Desktop and Claude Mobile, so it reached both her plan and her phone. Her brother, a developer who works in Claude Code, was outside it: the entry said that Claude Code, Team and Enterprise plans, and the Claude API were not part of the change.